Some tasks involve an app for which Claude has neither a connector nor a tool. In Claude Cowork and Claude Code, Claude may handle them on the screen itself: opening apps and files, clicking, typing, working in the browser, and running dev tools. The feature behind this is computer use, in beta in Claude Desktop (macOS and Windows) for Pro, Max, and Ultra plans. Nothing has to be configured beyond turning it on. Claude acts on the real applications without a sandbox in between, which makes the feature risky.